Lena maintains a small open source library and wants to study how the Model Context Protocol (MCP) project put its decision-making rules into practice. She went looking for code or tooling that shipped with the proposal.

What she should look for is documentation. SEP-932, the Specification Enhancement Proposal on MCP governance created on 2025-07-08, pointed to pull request #931 for its reference implementation, which listed two files:

- `/docs/community/governance.mdx` held the full governance documentation.
- `/docs/community/sep-guidelines.mdx` held the guidelines for the SEP process, which manages protocol changes.

The pull request is at https://github.com/modelcontextprotocol/modelcontextprotocol/pull/931. Lena can read the first file for MCP governance as a whole and the second for the proposal process. SEP-932 has Final status and is kept as a historical record, so changes made after finalization are not reflected in it.